**Caching chat history as it grows**

A chat application on the Claude Messages API can cache its history turn by turn rather than have it processed again in full. Two places get marked in each request: the system prompt block and the last content block of the newest user message, which is written as a list of blocks. The mark is `"cache_control": {"type": "ephemeral"}`, and blocks carrying it are explicit cache breakpoints. This Python call shows both:

```python
client = anthropic.Anthropic()

response = client.messages.create(
    model="claude-opus-5-6",
    max_tokens=1024,
    system=[
        {
            "type": "text",
            "text": "...long system prompt",
            "cache_control": {"type": "ephemeral"},
        }
    ],
    messages=[
        # ...long conversation so far
        {
            "role": "user",
            "content": [
                {
                    "type": "text",
                    "text": "Tell me more about Mars.",
                    "cache_control": {"type": "ephemeral"},
                },
            ],
        },
    ],
)
```